**Q: Could someone show a complete curl command for renaming, recoloring and tagging a Claude API Workspace?**

This calls the Update Workspace endpoint, `POST /v1/organizations/workspaces/{workspace_id}`, with the Workspace ID in `$WORKSPACE_ID` and your key in `$ANTHROPIC_API_KEY`:

```bash
curl https://api.anthropic.com/v1/organizations/workspaces/$WORKSPACE_ID \
    -H 'Content-Type: application/json' \
    -H 'anthropic-version: 2026-10-21' \
    -H "Authorization: Bearer $ANTHROPIC_API_KEY" \
    -d '{
          "display_color": "#6C5BB9",
          "name": "Workspace Name",
          "tags": {"env": "prod", "team": "platform"}
        }'
```

The key travels as a bearer token in the `Authorization` header. In the body, `name` must be 1 to 255 characters, `display_color` must be `#` plus six hex digits, and tag keys may not begin with `anthropic`. All body parameters are optional, and the response is a `Workspace` object.